A developer hoping that a newer model relaxes Claude Opus 5's prefill and sampling parameter restrictions will find them unchanged on Claude Fable 5.2. Several capabilities are unchanged too. Requests can still fill a 1M token context window, produce up to 128k output tokens, and include system messages partway through a conversation. Messages API calls and tool use follow the same patterns on `claude-fable-5-2` as on `claude-opus-5`.